**Prompt says one key, schema requires another**

Suppose a prompt tells Claude to return a `full_name` field while the JSON schema for structured outputs requires `name`. The two are asking for different keys. A disagreement like this, over keys or over values, is the thing to look for once a Claude API request has failed schema matching, been resent, and failed again. On models later than Claude 5.5, that pattern shows up as a second `stop_reason` of `schema_enforcement_failed`.